Losing contact with the Anthropic control plane is rated critical for a Claude Code self-hosted orchestrator, the optional process that launches runners when sessions queue. Its metric `claude_code_self_hosted_orchestrator_connected` is `1` after a successful poll and drops to `0` after any failed one, so Prometheus can test:

```
claude_code_self_hosted_orchestrator_connected == 0
```

That test, held `for: 2m`, is the sample alert `ClaudeOrchestratorDisconnected`, and you can adjust it to your fleet and SLOs. Self-hosted environments are available as a public beta to Team and Enterprise plans.